**Q: Someone told me Claude Managed Agents only works with the newest Opus. We're on `claude-sonnet-4-6`. Are we locked out?**

You aren't: `claude-sonnet-4-6` is supported. Claude Managed Agents (beta) supports twenty models:

- **Fable:** `claude-fable-5-2`, `claude-fable-5-1`, `claude-fable-5`
- **Mythos:** `claude-mythos-5-2`, `claude-mythos-5-1`, `claude-mythos-5`, `claude-mythos-preview`
- **Opus:** `claude-opus-5-6`, `claude-opus-5-5`, `claude-opus-5`, `claude-opus-4-8`, `claude-opus-4-7`, `claude-opus-4-6`, `claude-opus-4-5-20251101`
- **Sonnet:** `claude-sonnet-5-6`, `claude-sonnet-5-5`, `claude-sonnet-5`, `claude-sonnet-4-6`
- **Haiku:** `claude-haiku-5-5`, `claude-haiku-4-5-20251001`

The model is part of the agent definition, next to the system prompt, tools, MCP servers and skills. Two of the IDs carry a date suffix, `claude-opus-4-5-20251101` and `claude-haiku-4-5-20251001`, so copy those in full.